Enterprise Frontier Safeguards (EFS) on Google Cloud's Agent Platform, which is in beta, has a limited scope. It covers only the endpoints and Claude models listed in the setup guide that the Anthropic account team provides. An endpoint or model missing from that list is not covered. Batch prediction is excluded as well: EFS does not cover it.